Amendment A2 to the run1-toml Translation Rulebook in anthropics/code-migration-kit-with-claude-code was applied post-stress-test and bundled 10 amendments from `diff-report.md`. Its first item required defects in Python's toml 0.10.2 to be reproduced bug-for-bug in TypeScript and marked `BUG(port): <repro>`. Parity checks between the two versions assert the defective output, and fixes wait until after parity. Its second item covered index accesses whose Python counterpart can raise `IndexError`: they must replicate the throw with a bounds check or carry a marker, because "Silent undefined is a defect."